A marketing tool lets Claude send email campaigns, and its developer is thinking of letting tools start before Claude's turn has ended. The tool runner, a beta helper in the Claude SDKs that executes tool calls, has an option for this in two languages: `run_tools_eagerly` in Python and `runToolsEagerly` in TypeScript. With it turned on, a complete tool call can run before the turn stops.

The turn may still fail afterward. In rare cases a response doesn't match its schema, which models later than Claude 5.5 can report with the stop reason `schema_enforcement_failed`. The runner normally doesn't execute the calls of that failed turn, but an eager call may have run already. Sending an email is a side effect, and the option should stay off for tools with side effects, so the campaign tool runs without it.